**Correct-looking code, zero cache reads**

The prompt-building code reads cleanly, reviewers approve it, and Claude API responses still report no `cache_read_input_tokens`. Such cases can involve behavior that one request cannot reveal. A serializer may emit the same data in a different byte order on the next call, a dependency may shuffle keys or fields, or some value may shift only from request to request. Since the prompt cache requires a byte-identical prefix, any of these causes a miss. Seeing them takes two requests side by side, which is what diffing consecutive request payloads provides.